`deny_rules` belong in the ceiling only, according to the openshell-policy quickstart (anthropics/claude-quickstarts), where the ceiling is the signed limit on an agent's network access in NVIDIA OpenShell. Each needs a method and a path; every proof against a ceiling that has one without both fails. In a proposal or a starting grant, agentpolicy drops them before the proof. The OpenShell 0.1.2 prover would subtract them, including one with no path, which OpenShell does not enforce. Such a rule therefore has to fit the ceiling on its allows alone.